Brightness at full resolution and color at quarter resolution: that is how raw frames from the Zoom Video SDK are arranged in memory. A block of width × height bytes comes first and holds luminance, known as the Y plane. Two smaller blocks of (width/2) × (height/2) bytes follow, the first for blue-difference chrominance (U) and the second for red-difference chrominance (V). The Zoom plugin's Raw Video Capture example calls this arrangement the I420 planar layout of YUV420.